An Amazon Bedrock API key can stay valid indefinitely when it was given no expiration date, and otherwise it works until that date arrives. What such a key may do with Claude in Amazon Bedrock is determined by the IAM user it belongs to. Exploration is the only use that AWS recommends for it. This type is the long-term bearer token, as opposed to the short-term one that lasts up to 12 hours.